Each Monday a regional sales manager types nearly the same request for a pipeline update into Slack. In weeks when she forgets, the team meets without one.

Anthropic's Claude Tag guide for startups (November 13, 2026) separates two kinds of work for Claude Tag, which is Claude working in Slack channels. Many use cases are reactive: something happens, and Claude responds. Her Monday message is of that kind. Routine reporting is the other kind, which the guide describes as "work Claude owns on a schedule, the way a teammate owns a recurring deliverable."

The feature for this is Routines in Claude Tag. A user describes the outcome once. Claude then runs it every time and posts the result where the team already works. The guide's own example of Routines shows a teammate asking for a Monday pipeline update and Claude posting a weekly digest with a chart.